A contractor who supports two agencies sits down in the first agency's office and tries to sign in to Claude for Government with the account the second agency gave her. Instead of a chat window, she gets a page titled **This account isn't permitted from this network**.

That page comes from a tenant restriction. The first agency's network proxy adds an `Anthropic-Allowed-Tenant-Ids` header to every request, listing the tenants that may be reached from its network, and the second agency's tenant is not on that allowlist. Claude for Government runs the check at sign-in, so the refusal appears at the sign-in screen rather than after authentication completes.

The page offers two ways forward: sign in with an authorized account, or contact the IT administrator. For this contractor, the account to use is one that belongs to a tenant on the allowlist.